# Decision guide: who starts the usage-limit wait in Claude Code?

When a claude.ai usage limit stops a task, Claude Code v2.1.234 or later can wait and continue after the reset. Three questions tell you whether the wait starts by itself, needs you, or isn't possible.

**1. Is the wait offered?** It isn't in background sessions or `-p` runs, nor with API keys, cloud providers, or usage-based billing, where each request is metered. An LLM gateway without a saved claude.ai login is excluded too, because a saved claude.ai login must be the active credential.

**2. Will Claude Code start it unprompted?** Automatic continue is on by default in interactive sessions signed in with a claude.ai subscription, with three exceptions:

| Case | Detail |
| :- | :- |
| Remote Control or agent team teammate session | A person at that terminal can still start a wait |
| Reset more than 24 hours off | A weekly limit can reset days out |
| Opus or Sonnet limit while you run a model outside that family | Your next turn may not hit that limit |

The third exception doesn't cover `opusplan` or other model settings that run plan mode on the limited family.

**3. How do you start it by hand?** In those cases, and whenever automatic continue is off, the usage-limit options menu opens once per reset window when you hit a limit at your own terminal. Choose the row starting **Wait here, then continue automatically**. In Remote Control and teammate sessions, run `/rate-limit-options` to open the menu yourself.

A wait picked from that menu is also sturdier. If the setting turns off or the reset slips past 24 hours, only a wait that Claude Code started itself ends, while yours keeps counting down.